**Q: My script went through every Claude Tag Bundle the API listed and removed a plugin from each. Am I done, or could Claude still load it in Slack?**

You may not be done. Listing Bundles (the objects that give Claude tools in Slack) with the Claude Tag API, which is in beta for Claude Enterprise organizations only, can miss other places where a plugin is attached. These include:

- All of Slack
- A particular Slack workspace
- A Slack channel where an admin or a member added the plugin

Open claude.ai and remove the plugin from those places as well. After that, a session that's already running might still keep the plugin.